**Can one Ruby process hold two Anthropic clients, one that emits OpenTelemetry spans and one that stays silent? Or is tracing all-or-nothing per app?**

It can hold both. In the Anthropic Ruby SDK, the `open_telemetry:` argument is passed to each `Anthropic::Client.new` call, so two clients in the same application can carry different settings:

```ruby
client = Anthropic::Client.new(open_telemetry: {tracer_provider: OpenTelemetry.tracer_provider, traces: {content_mode: :content}})
quiet_client = Anthropic::Client.new(open_telemetry: false)
```

The first line passes a hash that configures tracing: it names the tracer provider and sets the content mode to `:content`. The second line passes `false`, which turns tracing off for that client. Send the Claude API calls you want traced through `client`, and route the rest through `quiet_client`. The tracer provider has to be registered before the first call that should be traced.